A bill held back for a good reason still has a vendor waiting on it, and silence turns a careful exclusion into a late payment. Claude is therefore told to list each held bill with its cause, such as a mismatch between billed and received quantities, a missing receiving record or an unreadable total, and to say whether any are late and which need the vendor. That requirement is set by the ap-processor skill in Anthropic's Small Business plugin.